**Character-based chunking as the fallback**

Character-based chunking divides text by character count to make the pieces that a RAG (Retrieval Augmented Generation) pipeline retrieves. The Claude Academy course "Claude with Amazon Bedrock" describes it as the most reliable fallback among chunking methods, because it works with any document type. For user-uploaded documents that come with no formatting guarantees, it is often the safest bet.